The outcome of a server-evaluated call shows up twice on its event in the Claude Managed Agents beta, once at the top level and once nested, so either copy will do. That duplication belongs to the `auto` form of `evaluation`, which also gains a `reason_code` when the result is `ask` or `deny`. The fixed policies are simpler: `{"type": "always_allow"}` goes with `"allow"` and `{"type": "always_ask"}` with `"ask"`. An allowed `auto` call carries no reason code:

```json
{
  "evaluated_permission": "allow",
  "evaluation": {"type": "auto", "evaluated_permission": {"type": "allow"}}
}
```